Push-based integration is one of two ways to connect a Claude ticket router to a support workflow. The support ticket system, for example Zendesk, starts the process by sending a webhook event to your routing service. That event triggers your code, and the service then classifies the intent of the ticket and routes it. The ticket system is the initiator in this design.